**If we switch from the Messages API to Managed Agents, will we lose between-call reasoning on the model we already use?**

It depends on your platform and on the model's status there. Interleaved thinking, which is Claude reasoning between tool calls, is listed for Managed Agents on three platforms: the Claude API, Claude Platform on AWS and Claude Models on Google Cloud (Anthropic managed). On each, the Managed Agents models match the ones marked available in that platform's Messages API. Claude Sonnet 4.6, for example, carries over on all three.

Two cases don't carry over. The beta models, Claude Opus 4.5 and Claude Haiku 4.5, aren't listed for Managed Agents. Amazon Bedrock and Amazon Bedrock (bedrock-runtime) list interleaved thinking for the Messages API alone.